A whole-application user profile is a single user profile that covers an entire application for Enterprise Frontier Safeguards (EFS) on Claude Platform. Two conditions must both hold before you can use one. First, your answer to the question about your end users is No. Second, you are the party that holds the key and the bucket. With both conditions met, one user profile serves the whole application for EFS.